Mei maintains a Node.js tool that should run the same vulnerability scan each time she starts it, without depending on how a request happens to be worded. Her instructions already live in an Agent Skill, a `SKILL.md` file at `.claude/skills/security-check/SKILL.md`. The TypeScript Claude Agent SDK, published as `@anthropic-ai/claude-agent-sdk`, lets her dispatch that skill directly by passing its name with a leading slash as the prompt. She iterates over the messages from `query()` and prints `message.result` only for a message whose type is `result` and whose subtype is `success`:

```typescript
import { query } from "@anthropic-ai/claude-agent-sdk";

for await (const message of query({
  prompt: "/security-check",
  options: { maxTurns: 10 }
})) {
  if (message.type === "result" && message.subtype === "success") {
    console.log(message.result);
  }
}
```

Here `maxTurns` is set to 10, and the printed text holds the scan findings.